**Q: Which Claude models can request several tools at once? Need exact IDs.**

The feature is called parallel tool use: one Claude response can carry more than one `tool_use` block. Twenty model IDs support it, grouped here by family:

- Fable: `claude-fable-5-2`, `claude-fable-5-1`, `claude-fable-5`
- Mythos: `claude-mythos-5-2`, `claude-mythos-5-1`, `claude-mythos-5`, `claude-mythos-preview`
- Opus: `claude-opus-5-6`, `claude-opus-5-5`, `claude-opus-5`, `claude-opus-4-8`, `claude-opus-4-7`, `claude-opus-4-6`, `claude-opus-4-5-20251101`
- Sonnet: `claude-sonnet-5-6`, `claude-sonnet-5-5`, `claude-sonnet-5`, `claude-sonnet-4-6`
- Haiku: `claude-haiku-5-5`, `claude-haiku-4-5-20251001`

Copy the strings carefully. Two of them end in a date suffix, `claude-opus-4-5-20251101` and `claude-haiku-4-5-20251001`, while the other eighteen IDs in the list have none. With any of these models, write your tool-handling code to expect several calls in a single assistant turn.